Field surveyors at a mapping company type a job number into the title of each claude.ai chat, and a developer's regular expression digs it out for monthly reports. Typos break the pattern often.

Chat tags fit this need. In eligible Claude Enterprise organizations, users can set tags, such as a cost code, on a chat that isn't in a project. The Compliance API's List chats and Get chat messages both return a `tags` object that maps each tag's key to its current value:

```json
"tags": {"cost_code": "CC-4410"}
```

Because List chats carries the object, the report can read it without fetching message content. Eligibility is explained in the Claude Help Center article "Track spend by cost code with project tags." Users can also set tags on local sessions and remote sessions. The chat endpoints need a Compliance Access Key with `read:compliance_user_data`.